Tomasz maintains deployment scripts written as `.ps1` files, but he now develops on a Mac. He wants Claude Code to work in PowerShell there instead of relying on Bash wrappers that he wrote himself.

Claude Code includes a PowerShell tool. On Linux, macOS, and WSL, he enables it by setting `CLAUDE_CODE_USE_POWERSHELL_TOOL` to `1`. The tool requires `pwsh` on the `PATH`, so PowerShell must be installed and reachable from his shell first.

```bash
export CLAUDE_CODE_USE_POWERSHELL_TOOL=1
claude
```

Adding the `export` line to `~/.zshrc` makes the choice apply to every session. His colleague, who runs Windows without Git Bash, has nothing to configure, because on such a machine Claude Code enables the PowerShell tool automatically.